**`~~category` placeholders in the Common Room plugin**

`~~category` is the placeholder form used in the files of the Common Room plugin, a partner-built plugin in the anthropics/knowledge-work-plugins GitHub repository. The two tildes are followed by the name of a kind of tool, and the whole token stands for whatever tool the user connects in that category. The plugin defines two such placeholders:

```
~~calendar
~~conversation intelligence
```

A reference to `~~calendar`, for example, means the calendar tool that the user has connected, rather than one fixed product.